A threshold compaction block, produced by the Claude API's own threshold compaction, is a restart point for the preserved-thinking check on `messages`. On models such as Claude Fable 5.2 and Sonnet 5.5+, that check validates replayed thinking blocks against the conversation as sent, and it ignores the messages that come before the last such block. `prefix_diff.py`, the script that diffs consecutive captured requests, follows the same rule and states in its output when it compared from a compaction block.